A developer who recently joined a language-school chain is preparing an internal lesson-planning tool on Claude Platform on AWS. She opens the Verification Portal to agree to a safeguards beta's conditions, finds a different button than expected, and doesn't know whether a colleague has already started the process.

The label on the portal's **Enterprise Frontier Safeguards** (EFS) card answers that. **Apply** means that she needs to apply for EFS. **View** means that her company has already applied.

In the **View** case, she checks the application's page. If it shows **Finish setup**, clicking it takes her to the terms. If it doesn't, she waits for Anthropic's decision. When she can't open the portal, or none of these cases explains the missing access, she asks the Anthropic account team or contacts support.